A technical writer, Amara, built an extension that remembers which chapter of a manual she is revising. She wants that note to be there when she reopens the conversation tomorrow, and to roll back if she steps the conversation back.

Claude Code 2.1.333 added an option for this to `$.state.set`, the call with which a mod (plugin code that extends Claude Code) stores a value:

```
lasts: "transcript"
```

A value set this way has four properties. It comes back on resume, it comes back on fork, it follows a rewind, and it survives compaction. For Amara, the chapter returns when she resumes or forks the session, tracks the conversation when she rewinds, and is still there after a long session is compacted.